**`suggestion`, `permission` and `remember` theme tokens in Claude Code**

In a Claude Code custom theme, `suggestion` has two jobs: it colors autocomplete suggestions and the selection highlight in pickers. `permission` sets the color of permission prompt borders. `remember` colors the memory and `CLAUDE.md` indicators. A custom theme is a JSON file in `~/.claude/themes/`, and each of these tokens is a key in its `overrides` object:

```json
{
  "base": "dark",
  "overrides": {
    "suggestion": "#38bdf8",
    "permission": "#f59e0b",
    "remember": "#a78bfa"
  }
}
```